A product designer is sketching screens for a desktop book club app. Some meetings have four readers, others have an author talking to a crowd, and he wants to know which arrangements of faces to draw before handing off to the developer.

The app uses the Zoom Video SDK for Windows, a C++ library. The Zoom plugin for Claude, a partner-built plugin in anthropics/knowledge-work-plugins, has a video-sdk/windows skill that lists four layout strategies for multi-user video:

- A grid layout, such as 2x2 or 3x3.
- A gallery view that scrolls.
- A large active speaker with thumbnails.
- Picture-in-picture.

The designer could draw a 2x2 grid for four readers and the large active speaker with thumbnails for author talks. The same skill says multiple participants need one HWND (a Windows window handle) per user, so each tile in his sketches corresponds to a separate window or panel.